**First steps after connecting tinysend to Claude**

On a person's first connection to tinysend, or when they ask what it can do, Claude has a skill that sets out how to begin. Claude is told to look for the newsletters this connection is allowed to use and to explain what sending does. If no newsletters turn up, it should offer to start one. These directions come from `tinysend-onboarding`, a skill in the Tinysend plugin on the Claude marketplace.